**Loading split MCP configuration and cancelling MCP sign-in in Claude Code**

Two MCP (Model Context Protocol) needs were covered on August 11, 2025, by Claude Code 1.0.73. A user who had started an OAuth authentication flow for MCP and wanted out could cancel it with the Esc key. A user whose MCP configuration was spread over more than one JSON file could pass those files together, separated by spaces, to one command-line flag, written as `--mcp-config file1.json file2.json`.